A treasury accountant has two changes in mind. One affects how gains are calculated for the whole company. The other affects only one wallet on Arbitrum. She is unsure whether these belong in the same place in TRES Finance.

They belong to different levels, as the tres-settings-management skill in the TRES Finance plugin for Claude Code explains. Organization Settings apply to the entire org. They cover how cost basis is calculated, which features are enabled, ERP behavior, pricing sources and commit scheduling, among others. Platform Settings apply per platform, such as Ethereum or Arbitrum, and optionally per wallet. They cover commit strategy, sync date boundaries, balance diff and asset filtering, among others.

Her change to gain calculation concerns cost basis, so it starts at the Organization Settings level. A change to that Arbitrum wallet's sync dates or asset filtering is a Platform Setting, applied to that wallet.